**I enabled previews for the session, but this stream has none**

*One of my clients already turned on event deltas for our Claude Managed Agents session. A second client connects to the same session and sees only complete `agent.message` events. Shouldn't the setting stick?*

It doesn't stick: the `event_deltas[]` query parameter applies to each connection, not to the session. Event deltas are the beta live text previews, delivered as `event_start` and `event_delta` events. A stream that shows buffered events without either of those has two possible explanations. Either this particular connection never opted in, or the turn never touched the thread you are streaming. Your case looks like the first, so add the parameter to the second client's request too:

```
GET /v1/sessions/{session_id}/events/stream?event_deltas%5B%5D=agent.message
```

Here `%5B%5D` is the percent-encoded form of `[]`.